**Analysis: what prompt caching can and cannot remove from an agent's cost**

Take one Claude Managed Agents coding session on Claude Opus 5.6 that runs for an hour, reads 50,000 input tokens and writes 15,000 output tokens. The model costs $4 per million input tokens and $20 per million output tokens. The Python below prices it twice at Anthropic's listed rates.

```python
output = 15_000 * 20 / 1_000_000              # 0.30
runtime = 1.0 * 0.08                          # 0.08
plain_input = 50_000 * 4 / 1_000_000          # 0.20
cached_input = (10_000 * 4 / 1_000_000        # 0.04
                + 40_000 * 4 * 0.05 / 1_000_000)  # 0.008

print(plain_input + output + runtime)         # about 0.58
print(cached_input + output + runtime)        # about 0.428
```

Without caching, output is the largest item, input is second and runtime is last. When 40,000 input tokens become cache reads, input falls from $0.20 to $0.048 and the total from $0.58 to $0.428 USD. The 0.05 is the cache read multiplier of Claude Opus 5.6; other models can have a different one.

Caching leaves the $0.30 of output untouched, so the next lever is the model. Claude Opus 5.6 is the starting point for most workloads. From there, try a lower effort level, or a lower-cost model such as Claude Sonnet 5.6 or Claude Haiku 5.5, and compare cost per completed task.

Two strategies remain alongside model choice and caching: send tasks that are not time-sensitive through the Batch API (outside Managed Agents sessions, which have no batch mode), and monitor token consumption for further savings. High-volume agent applications can ask Anthropic's enterprise sales team about custom pricing.